**Self-test: order and verification when removing an MCP tunnel install**

These exercises cover Claude Enterprise MCP tunnels with more than one install of the tunnel stack.

**1. Put the removal steps in order:** delete credentials, revoke tokens, test a remaining install, find which installs share the certificate authority (CA), stop the install, revoke the CA, move the CA.

*Answer:* Find out which installs share the CA, move the CA if added hosts stay, test a remaining install, stop the departing install, revoke its tokens, revoke its CA if nothing else uses it, and delete its credentials.

**2. Who generates the test traffic, and how?**

*Answer:* A member of the organization. In their claude.ai connector settings, they click **Connect** on the connector to sign in, then ask Claude to use one of its tools.

**3. Ten minutes after the call, the log command prints nothing. Why?**

*Answer:* It reads only the last 2 minutes. Repeat the call and run the command within that window, using the remaining install's own context, name, and directory.

```bash
# Helm
kubectl -n mcp-tunnel logs -l app.kubernetes.io/component=gateway \
  -c mcp-proxy --prefix --tail=-1 --since=2m | grep "request completed"

# Docker Compose
docker compose logs --since 2m mcp-proxy | grep "request completed"
```

**4. Several lines appear. Which one matters?**

*Answer:* The one whose `request_host` is the connector's hostname. Its `status` field carries the MCP server's response.

**5. Interpret `202`, `401`, and no line at all.**

*Answer:* `202`, like `200`, at the time of the request shows a working tunnel. `401` is normal before sign-in. No line, or any other status for the call, means tracing where the request failed.

**6. When may the test be skipped?**

*Answer:* Only when calls already fail on every install. Otherwise, repeat it until a remaining install logs `200` or `202`.